**All except** is the **Workspaces** option that gives a Claude API telemetry destination broad coverage with exclusions. It behaves like **All**, which takes in every workspace of the organization, including the Default Workspace and any created later, but it leaves out the workspaces you pick. **Selected** works the other way and covers only what you pick. The choice is made when the destination is added. Each enabled destination that covers the workspace where a request or session runs is sent its OpenTelemetry spans.